**A conflict appears and Claude doesn't respond**

When the base branch moves ahead and your pull request ends up with a merge conflict, GitHub sends no webhook for it. Claude therefore gets no event to act on, even while it is watching that pull request. The remedy is manual: go into the Claude Code session and request a rebase. This gap is a limit of auto-fix, which can't pick up conflicts unprompted.